Two limits govern how a new Claude Code setup, skill or demo joins the Anthropic DevRel team's playground. The first concerns who: nobody other than Anthropic staff adds entries. The second concerns where: the work takes place in a private source repository, not in the one that the public sees on GitHub. The public repository that these rules describe is anthropics/claude-code-playground.